Additional `cache_control` breakpoints in a Claude API request are free. A breakpoint marks the end of a prompt prefix for prompt caching, and adding more of them doesn't increase costs, because billing follows the content that is actually cached and read. What extra breakpoints provide is control over which sections can be cached independently. A request can define up to 4 of them, for example to separate tools that rarely change from context that updates daily.